**references/api.md in the asana-api skill**

`references/api.md` is an endpoint reference for the Asana REST API. It ships inside the asana-api skill of the asana plugin, in Anthropic's GitHub repository anthropics/claude-tag-plugins, at the path `asana/skills/asana-api/references/api.md`. Its coverage runs across users and workspaces, projects and sections, tasks, task search, stories (Asana's comments and activity), subtasks and dependencies, tags, attachments, custom fields, teams and portfolios, webhooks, the Batch API and audit log events.